**Setting defaults for sessions dispatched from Claude Code's agent view**

Agent view is where Claude Code dispatches and monitors parallel background sessions, and the default permission mode, model, effort or agent for those dispatched sessions can be chosen at launch. Pass `--permission-mode`, `--model`, `--effort` or `--agent` to `claude agents`, run from an interactive terminal. Four options familiar from the top-level `claude` command carry over too, since `claude agents` also accepts `--mcp-config`, `--plugin-dir`, `--add-dir` and `--settings`.